**What has to be in hand before I approve an internally written Agent Skill, and who's allowed to review it?**

Require two things before approval. One is a security review using the review checklist, which includes steps such as reading all of the Skill directory's content, running its scripts in a sandboxed environment, and checking for hardcoded credentials and network calls. The other is an evaluation suite, the set of representative test queries for that Skill. As for the reviewer, establish separation of duties: Skill authors should not be their own reviewers, so assign someone other than the person who wrote it. Being written in-house earns no exemption, because the checklist applies to Agent Skills from internal contributors as well as third parties.